An expired API key, or one whose permissions don't cover Claude's request, can make a site refuse the key you stored for Claude Science (beta). In either case the saved key needs swapping for a working one. To do that in Claude, choose **Replace key** and paste in the new key, keeping it out of your chat messages.